Two weeks ago, in-house counsel at a retail chain began looking into a complaint about a store manager. Back from leave, she cannot remember whether the matter was already set up, and she worries that starting it again could wipe out the record built so far.

The `investigation-open` skill in the `employment-legal` plugin, from Anthropic's claude-for-legal repository, has an instruction for this case: "If a matter with the same slug already exists, warn before overwriting." The slug is the short name that identifies the matter. The check is relevant because the skill creates a persistent investigation log each time it opens a matter.

If she runs `/employment-legal:investigation-open` and the slug matches an existing matter, Claude is told to warn her before anything is overwritten. The condition is a matching slug, so that is the case the warning covers.